**Q: Someone told me the "I Can't Imagine" test in the Bio-Research plugin screens out ideas that are too far-fetched. True?**

No, it is a prompt for producing ideas. It is Intuition Pump #3 in the scientific-problem-selection skill of Anthropic's Bio-Research plugin, and it has the scientist complete this sentence: "I can't imagine a future in which we don't have ____, but it doesn't exist yet." The aim is to name a capability that seems inevitable but is still missing. Four examples are offered: designing highly efficient enzymes as we design other proteins, delivering genome editing payloads to any cell type in vivo, 3D tomographic imaging of live cells at molecular resolution, and proteome-scale sequencing with the throughput of RNA-seq.